A furniture retailer's support bot runs on Claude Sonnet 5.5 with reasoning switched off for order-status questions and effort left unset elsewhere. The developer swaps in the newest Sonnet, gets 400 errors on the order-status path, and notices that other answers seem to have shifted.

Two changes in Claude Sonnet 5.6, the current Sonnet, apply. Thinking can't be turned off on this model, and `between_tools`, the thinking type that turned it off on Claude Sonnet 5.5, returns a 400. That setting has to be removed. Default effort is also `medium` on Claude Sonnet 5.6, down from `high` on Claude Sonnet 5.5, so the bot must set effort to `high` explicitly if it wants that level.

Prices match Claude Sonnet 5.5: $2 input and $10 output per million tokens, with cache reads at $0.10. Context is 1M tokens and max output is 128K.